A strategy consultant preparing a sector briefing has to draw on news, call transcripts and market reports, and he wonders whether his firm's data provider offers anything in Claude for written material of that kind. For PitchBook clients, PitchBook Premium in the Claude marketplace lists five analysis tools:

```
pitchbook_get_news_analysis
pitchbook_get_call_transcripts_analysis
pitchbook_get_private_market_reports_analysis
pitchbook_get_public_market_reports_analysis
pitchbook_get_help_center_analysis
```

Each name ends in `_analysis` and states its subject: news, call transcripts, private market reports, public market reports and the help center. Private and public market reports have separate tools. The five are part of the 23 tools on the PitchBook Premium page, claude.com/marketplace/plugins/pitchbook, where "Add to Claude" is the button that adds it.